**I asked the Claude Security plugin to fix a few findings, and for one of them I got a short note with no patch. Did something break?**

That outcome is part of the design. In Claude Code, every patch that the Claude Security plugin drafts goes to an independent reviewing agent before delivery, and the review has to vouch for three things:

* The patch addresses its one finding.
* It introduces no new vulnerability.
* It leaves behavior otherwise unchanged.

All three are required. If the reviewer can't vouch for even one of them, the plugin delivers a short note explaining why in place of the patch. Read that note to learn the reason your finding came back without a fix.